**Counting birds in cropped trail-cam frames**

*Frames are blurry, roughly 180 px, sometimes tilted. How much should I trust the flock sizes Claude Opus 5.6 gives?*

Treat them as rough estimates, for two separate reasons. Your inputs hit the conditions under which Claude models, Claude Opus 5.6 included, might hallucinate or make mistakes: low quality, rotation, and very small size under 200 pixels. Supply frames that are clear, correctly oriented, and not too blurry or pixelated.

Better frames won't make the tally exact. Claude's object counts are approximate and might not be precisely accurate, particularly when an image has large numbers of small objects, which describes a flock well. Verify any count you plan to record.